A solo developer of a grant-proposal drafting tool on Claude Fable 5.1 has scheduled three full eval runs to test a rewrite of the app's history handling. Each run takes an afternoon, and one of them can be cancelled.

The rewrite targets preserved thinking: the Claude API requires each replayed `thinking` block to match the conversation recorded in its `signature`, so edits to earlier turns invalidate later reasoning. In the three-arm validation protocol, Arm 1 is the harness as it stands today, and its number is the score the eval already produced, with no new run. That score is a clean baseline only if those runs got no 400s from this check. The other two arms are the new work: the unchanged harness and then the fixed one, on the same frozen inputs, each with `drop_block` set in the eval runner so that mismatched reasoning is dropped.